**This is driving me nuts: I pick a model in Claude Code, open a fresh session later, and it's on something else. What should I check?**

Five causes are worth checking when a `/model` pick doesn't carry over:

1. The pick lasted one session. Pressing `s` in the picker or launching with `--model` does that, while pressing `Enter` in the picker saves a default.
2. Another setting takes priority. Look at project and managed settings, `ANTHROPIC_MODEL` in your shell, and your organization default.
3. Your choice didn't save.
4. You resumed a session, and resumed sessions normally keep their saved model.
5. A newer model replaced your pick. To stay on one version in the terminal, save its full ID with a command such as `/model claude-opus-5-5`.

Running `/status` shows which model the session is on.